**We call `Order.model_json_schema()` and feed the result to `beta.messages.create()` via `output_format`. For `anthropic` Python 1.x, is there one required rewrite or do I get a choice?**

There are two valid replacements, and you need one of them because `output_format` is gone from `beta.messages.create()` in 1.x. The first keeps `create()` and nests the same dict under `output_config`. The second switches to `parse()` and passes the `Order` class directly.

```python
# Option 1: keep create()
client.beta.messages.create(..., output_config={"format": {"type": "json_schema", "schema": Order.model_json_schema()}})

# Option 2: use parse()
client.beta.messages.parse(..., output_format=Order)
```

Option 2 is usually the better one. If you take option 1 and the call already passes an `output_config`, for example one holding `effort`, merge the `format` key into that existing dict.